**Getting users working while the bootstrap server is down**

A newspaper's IT lead, Sofia, has editors and developers stuck at launch in Claude Desktop because the bootstrap server, the HTTPS endpoint that returns each user's configuration, is offline and their devices wait for its connection.

She can move the configuration into the device profile temporarily:

1. Remove old inference keys and outdated settings from the profile.
2. Add the server's connection, model list, restrictions, and other settings in the profile's own format, with keys such as `inferenceProvider`.
3. Keep retention periods out, because they can delete sessions irrecoverably.
4. Set `bootstrapEnabled` to `false`.
5. Deploy all changes together and have users restart.

Her server sends the two groups different settings, so she builds one profile for each group, and users keep their own connection and restrictions. Organizations using the Enterprise Admin Console under HIPAA should wait out the outage instead.